An event or webinar can be measured before, during and after it runs. Interest generated is counted in registrations, and conversion from registration in attendance rate. Questions, polls and chat activity make up engagement during the event. Afterward, leads or pipeline from attendees are post-event conversions, while the downstream audience from recordings is content repurposing reach. The list comes from the event/webinar campaign metrics in the campaign-plan skill of the marketing plugin in Anthropic's anthropics/knowledge-work-plugins repository.